Late in the afternoon, a mobile app contractor wraps up a long session with Claude. Partway through, he had to explain how the project's test setup works, because the project notes said nothing about it. He would like that knowledge written down before he closes the session.

The `/revise-claude-md` command in Anthropic's CLAUDE.md Management Plugin is made for this moment. It captures learnings from the current session into CLAUDE.md, the file that holds project memory. The command belongs at the end of a session, and the time to use it is when that session revealed missing context, as his did. He types:

```
/revise-claude-md
```

Had his concern been that the code changed and the file fell behind, the plugin's `claude-md-improver` skill would be the match, since it audits CLAUDE.md files against the current codebase state.